**The `agent_id` field on `SDKAssistantMessage`**

`agent_id` identifies the subagent that produced an assistant message in the TypeScript Agent SDK, and it requires Agent SDK v0.3.292 or later. Main-thread messages don't have it. The value equals the `task_id` on that subagent's `task_started` event and its other task events, and it stays the same when the subagent is resumed. For a nested subagent, meaning one spawned by another subagent, the field names the nested subagent and not its spawner.

```typescript
if (message.type === "assistant" && message.agent_id) {
  console.log("from subagent", message.agent_id);
}
```